**Members with empty input: `screenshot`, `cursor_position`, `left_mouse_down`, `left_mouse_up`**

These four members (individual actions) of the Claude API computer use toolset, `computer_toolset_20260801`, take `{}` as input. `screenshot` captures the full display and returns an image. `cursor_position` gives the cursor's current `[x, y]` as text. `left_mouse_down` presses the left button and `left_mouse_up` releases it, both at the current cursor position, which `mouse_move` sets beforehand.

```json
{ "type": "tool_use", "id": "toolu_...", "name": "left_mouse_down", "toolset_name": "computer", "input": {} }
```